A bucket held by you or by your customer is the destination for that customer's safety records when you serve them Claude with Enterprise Frontier Safeguards (EFS), a beta offering for customer traffic. Two kinds of content arrive there. One is related metadata. The other consists of copies of the prompts and the responses in encrypted form, which EFS calls Sealed Safety Data.